**Questions and answers: what the Claude Messages API accepts in `messages`**

In a Claude Messages API request, `messages` is an ordered list of entries, each with a `role` and `content`. These questions come up when a developer first assembles that list for a chat feature.

*Will the API remember my previous request?*
No. The Messages API is stateless, so each request in a multi-turn conversation has to carry the whole history in `messages`. The exception is a message thread; code that doesn't use one resends everything.

*Which role opens the list?*
The `user` role. An application that shows a canned welcome line in its interface cannot place that line first as an `assistant` entry.

*Do `user` and `assistant` entries have to alternate?*
They don't. Neighbouring entries with the same role are valid, and the API merges them into a single turn. In this Python SDK call, the two `user` entries count as one turn:

```python
import anthropic

client = anthropic.Anthropic()
response = client.messages.create(
    model="claude-opus-5-6",
    max_tokens=1024,
    messages=[
        {"role": "user", "content": "Suggest a name for a bakery."},
        {"role": "user", "content": "It sells only sourdough."},
    ],
)
```

*Can a system message appear partway through a conversation?*
Yes, provided the model supports it. An entry with `role: "system"` is allowed mid-conversation on supporting models, so confirm support for the chosen model before depending on it. Such an entry still cannot be the first one, because that position belongs to `user`.

*Does that need a beta header?*
None is required for mid-conversation system messages.